Under the `k12-lesson-plan-creation` skill in anthropics/k12-teacher-skills, `lesson.json` is the file that holds a lesson's content, and nothing students read or use belongs on a page unless it is in that file. Decoration is the exception. If Claude added something while designing the pages, the skill tells it to put that addition into `lesson.json` and the plan first.